Picture a Claude cost search in which the top model tier misses the eval's quality floor at low effort and clears it at medium, becoming the incumbent at cost c*. The tier beneath may still hold cells whose projected cost is less than c*, where a smaller model at greater effort competes with a smarter one spending little. Testing those cells is allowed after such a fail-then-pass. They are the overlap probes, the sole branch in the model × effort walk.